**Weird result: at reduced effort, my Claude app failed cases 4 and 17 on Monday, then passed both on Tuesday and failed two others. Is my eval harness broken?**

Not necessarily, because this is the expected pattern. Lowering Claude's effort doesn't make a fixed set of eval cases fail. The failures move between runs, since shallower thinking fails wherever the margin is thin. Any case that was being passed narrowly is a candidate on a given run, so Monday's failures and Tuesday's failures can differ under an identical configuration.

For a cost-reduction search, this means a single run's failure list isn't a stable description of what the lower effort level can't do. Judge the setting on aggregate results across multiple runs.